**Now that Claude Cowork exists, I assume it's the upgrade and I should use it for everything. Is there any reason left to open regular Claude Chat?**

There is, because Cowork does not replace Chat. Claude Chat, the turn-by-turn conversation, is the better choice in three situations. The first is a one-off question. The second is when you want a thought partner while you work through a problem. The third is a task that is light on context, without a spread of files or sources. Claude Cowork, where you delegate a job and review the result, fits when there is a clear deliverable and the work touches your files or tools. Talking through how to frame an argument, for example, belongs in Chat.